An error of one hour that cannot be seen for exactly half the year is the daylight-saving offset between the timestamps of different plant systems. Anthropic's Claude for Manufacturing plugin describes it as the classic case of records laid on one timeline without reconciliation, and it does so in the time-alignment reference that accompanies its `root-cause-capa` skill.